**Uniqueness and stability of `name` (Claude Enterprise Plugins API)**

A plugin's `name` in the Claude Enterprise Plugins API is its declared name, and it is unique only inside the plugin's own marketplace. Nothing makes it unique across the whole organization. How stable it is depends on who owns the plugin. For an organization-owned plugin, `name` is fixed. For a member's own plugin, `name` changes if that member renames the plugin in claude.ai.